**Q: I'm new to building Zoom integrations with Claude. Is there anything in Anthropic's plugin repo that explains the different Zoom tokens I keep running into?**

Yes. The partner-built Zoom plugin in Anthropic's knowledge-work-plugins GitHub repository has an oauth skill containing a reference called "Token Lifecycle". It covers how Zoom OAuth tokens are created, expire, refresh and revoke, which it calls critical for building reliable integrations.

The reference describes three token types. The access token authenticates API requests. The refresh token obtains new access tokens without the user authorizing again. The authorization code is a temporary code that gets exchanged for an access token. You can find the file at `partner-built/zoom-plugin/skills/oauth/concepts/token-lifecycle.md`.